**Q: I assumed `match` on a Claude API federation rule was just one condition string. Is that what comes back after an update?**

No, `match` is an object. It holds the conditions that a federation rule evaluates before minting an OAuth access token. The example response of Update Federation Rule (`POST /v1/organizations/federation_rules/{federation_rule_id}`) shows four keys:

```json
"match": {
  "audience": "audience",
  "claims": {
    "foo": "string"
  },
  "condition": "condition",
  "subject_prefix": "subject_prefix"
}
```

`audience`, `condition` and `subject_prefix` are strings, while `claims` maps names to strings. All populated matcher fields must pass. Sending `match` in an update replaces the entire object, so include every matcher that you want to keep. Rules on well-known shared issuers (GitHub Actions, GitLab, Buildkite, Terraform Cloud, Google) must constrain tenant identity, and that requirement is re-checked on every update.